Brewers at a craft brewery send their ingredient-research agent two very different kinds of job. "Compare these three hop varieties" has a few independent parts, while "survey everything published on this yeast strain" means reading fifty sources. The agent's instructions say only "split work among your copies."

In Claude Managed Agents (beta), a coordinator with both a `{"type": "self"}` roster entry (copies of itself to delegate to) and workflows enabled has two mechanisms, and its `system` prompt should cover each. One part tells it to give independent sub-questions to copies, one self-contained task each, then verify and combine the reports. The other says when to start a workflow run. For `client.beta.agents.create` in the Python SDK:

```python
system="You are a research assistant. When a request splits into independent sub-questions, delegate each to a copy of yourself, one self-contained task per copy, then verify and combine their reports. When a request needs dozens of sources read, start a workflow run that reads them in parallel and combines the findings.",
```